# Code review: a file download script for Claude Platform on AWS

A pull request adds a script that calls Download File, from the beta Files API, on Claude Platform on AWS. The submitted command:

```bash
curl https://aws-external-anthropic.$AWS_REGION.api.aws/v1/files/content \
    -H 'anthropic-version: 2026-10-21' \
    --aws-sigv4 "aws:amz:$AWS_REGION:aws-external-anthropic" \
    --user "$AWS_ACCESS_KEY_ID:$AWS_SECRET_ACCESS_KEY"
```

**Comment 1: the URL has no file ID.** Download File takes one path parameter, `file_id`, a string that identifies the File. It belongs between `files/` and `/content`, so the path should read `/v1/files/$FILE_ID/content`.

**Comment 2: add the session token.** The SigV4 signing options, `--aws-sigv4` and `--user`, are correct. The AWS form of this request also sends `x-amz-security-token` with the value of `AWS_SESSION_TOKEN`.

**Comment 3: add the workspace header.** The method defines three optional headers: the strings `anthropic-version` and `anthropic-workspace-id`, and `anthropic-beta`, which is an array of `AnthropicBeta`. Although `anthropic-workspace-id` is marked optional on the method, Anthropic's example request for AWS includes it, set from `ANTHROPIC_AWS_WORKSPACE_ID`. Please match that. The example sends no `anthropic-beta` header, so its absence here is consistent.

The revised command:

```bash
curl https://aws-external-anthropic.$AWS_REGION.api.aws/v1/files/$FILE_ID/content \
    -H 'anthropic-version: 2026-10-21' \
    --aws-sigv4 "aws:amz:$AWS_REGION:aws-external-anthropic" \
    --user "$AWS_ACCESS_KEY_ID:$AWS_SECRET_ACCESS_KEY" \
    -H "x-amz-security-token: $AWS_SESSION_TOKEN" \
    -H "anthropic-workspace-id: $ANTHROPIC_AWS_WORKSPACE_ID"
```

**Comment 4: one region variable.** `AWS_REGION` appears twice, once in the hostname and once in the signing string, and the revised command draws both from the same variable.